**`429` at a spend limit and `x-should-retry: false`**

A `429` from an LLM gateway at a spend limit can make Claude Desktop retry for about three minutes or longer before it shows an error, unless the response carries `x-should-retry: false`. The Code tab then shows **Server is temporarily limiting requests**, and the Claude tab shows **Stopped by a limit**. Code shows **Spend limit reached** in two other cases: a Claude apps gateway did the blocking (depending on version and session type), or, in version 20.24353.0 or later, the error has the `type` `budget_exceeded` and says "budget exceeded".